Seven connections packaged as one plugin: that is how the Claude marketplace listing for Hermoso presents the product. Five of those connections are Ad Research, Ads Reporting, Ads Manager, Social Scheduler and Creator Campaigns. The purpose, according to Hermoso's listing, is to let a person carry out advertising and marketing tasks from Claude through the Hermoso plugin.